**Background for one bot, or for the whole team's tools**

Kofi is building two things with the Claude Agent SDK. One is a release-notes bot whose tone guidelines matter nowhere else. The other is a maintenance agent for a repository where his teammates also work in interactive Claude Code sessions, and he is tired of keeping two copies of the repository's conventions.

The SDK offers two routes for context. The `systemPrompt` option injects context directly, with no `CLAUDE.md` file involved, which suits the release-notes bot. A `CLAUDE.md` file, the markdown file of persistent project instructions, is the choice when the same context should be shared between interactive Claude Code sessions and SDK agents.

For the maintenance agent, Kofi writes the conventions once in the repository's `CLAUDE.md` and includes `"project"` in `settingSources`. His agent and his teammates' sessions then work from one file.